**Our SIEM has browser strings and timestamps. Are those usable for matching against Claude's Compliance API data, or only user IDs?**

Both are usable. Correlation with a SIEM (security information and event management system) is done on the Compliance API's `Activity` records, the entries of the Activity Feed, and there are five join fields:

- `actor.user_id`
- `actor.email_address`
- `actor.ip_address`
- `actor.user_agent`
- `created_at`

Your browser strings line up with `actor.user_agent`, and your timestamps line up with `created_at`. The other three fields describe the same actor by user ID, email address, and IP address, so you can add them wherever your logs carry those values.